# Code review: a marketplace entry that must support older Claude Code versions

**Goal of the change:** let users on Claude Code v2.1.323 or later receive an earlier tagged release when their version is outside the newest release's `engines` range, the Claude Code versions that release supports. The plugin's `plugin.json` has the name `deploy-helper`.

Proposed `.claude-plugin/marketplace.json`:

```json
{
  "name": "your-marketplace",
  "owner": { "name": "Your Name" },
  "plugins": [
    { "name": "deploy-tools", "source": "./" }
  ]
}
```

**Comment 1, blocking.** The entry says `deploy-tools` and the manifest says `deploy-helper`. Claude Code uses the entry's name to look up tags, so the two have to agree. Fix the entry, not the manifest: a published plugin's `name` should never change, since existing installs are recorded under it and those users would lose the plugin. If `deploy-tools` is wanted as a label, put it in `displayName`.

```json
{ "name": "deploy-helper", "source": "./" }
```

**Comment 2.** The description suggests adding `engines` to this entry in a follow-up. Please set the range in `plugin.json` only. A range on the entry gets applied to any earlier release that defines none, and that can shut out the users this work is for.

**Comment 3.** The draft install notes have users add the marketplace repository with a `#stable` ref. Because the source is a relative path, they need to add it with no ref:

```bash
claude plugin marketplace add your-org/your-marketplace
```

Should the entry later move to a `github`, `url`, or `git-subdir` source, keep it unpinned as well, with neither `ref` nor `sha`.